The Build tier is the middle of three usage tiers on the Claude API, and it gives growing applications increased rate limits. Below it is the Start tier, with entry-level limits for getting started. Above it is the Scale tier, which has the highest standard limits and is meant for production workloads. Rate limits affect how many requests an account can make, and they vary by tier. Limits beyond Scale are not part of the standard tiers, so they require contacting Anthropic's sales team.